Amara is an Owner at a startup, and a developer asks her why two tasks started at claude.ai/code came up with different settings. One was started from the new-session screen, the other as a thread inside a project.

The difference comes from how Claude Code chooses a cloud environment, the configuration a cloud session runs in. While **Default** is the only environment, every session runs in it. Once several exist, sessions a person starts in the Desktop app, the mobile app, or at claude.ai/code use whichever environment the environment selector shows. If the person hasn't picked one, an organization default set by an Owner such as Amara fills the selection. Project threads are the exception: they take the environment set in the project's settings. The developer's second task followed the project, not the selector.